**Q: Why so strict about where `build-report.mjs` comes from? It's just a report script. If a search of my repo finds one, surely the agent can use it for the Claude API skill eval.**

It shouldn't, because the script is code that executes without anyone watching. The report builder runs unattended every round under your standing approval, so its location determines who can change what gets executed. The Claude API skill's extracted directory, shown as "Base directory for this skill" when the skill loads, sits outside your project. A write there still goes through a permission prompt, whereas a write in the working directory could land silently.

So look for `build-report.mjs` only in that skill directory. Never search the project for it, copy it into the project, or run a file of that name found elsewhere. If it is absent, use `build-report-lite.mjs`.